**Does Claude Code cache `headersHelper` output?**

*I figured Claude Code runs my MCP header script once and remembers the token. Our token service is getting more requests than I expected, though.*

Claude Code keeps no cache of that output. A `headersHelper`, the command that produces an MCP server's headers at connection time, runs anew for every connection: when a session starts and again on each reconnect. The condition is that the trust rule for project and local-scope servers must allow it to run.

Any token reuse is therefore your script's job. To reduce calls to the token service, have the script itself store a token and return it while it's still valid.